After a month consumed by one trial, a solo in-house lawyer at a construction firm worries that other matters have drifted: a date may have passed, and some entries may be weeks old.

Three date-based anomaly rules in `/portfolio-status`, part of the litigation-legal plugin in Anthropic's claude-for-legal repository, check the matter log `_log.yaml` for this:

```
Overdue deadline: next_deadline < today and status != closed
Stale:            last_updated < today - 30d and status != closed
Stale reserve:    materiality == reserved and last_updated < today - 60d
```

An open matter whose next deadline lies in the past is listed as overdue. One with no update in more than 30 days is listed as stale. The third rule targets matters whose materiality is recorded as reserved and that have gone over 60 days without an update; the skill's reason is that reserve recalibration is likely overdue. All three lists appear under "Anomalies & flags" in the rollup.